**`vault_ids` takes IDs only**

`vault_ids` departs from the path-based references used elsewhere in files for the Anthropic CLI's `ant apply`. On a Managed Agents deployment it expects `vlt_...` IDs. Apply the vault first, then read its ID from the lock file `claude-lock.json`, where each `resources` key is the file's path as the plan prints it.

```sh
ant apply vaults/team.yaml
jq -r '.resources["./vaults/team.yaml"].id' claude-lock.json
```